**Getting Claude for Government audit events into a SIEM continuously**

Audit events from Claude for Government reach a SIEM such as Splunk or Microsoft Sentinel because something asks for them regularly. Keep that process running: once it lags by more than 30 days, the missed events are unrecoverable. Each run fetches events from the Compliance API, posts them to the HTTP ingest endpoint of the SIEM, and records a time watermark so the following run continues from the same point. In most deployments this is a small scheduled worker that polls at a fixed interval.